**Q: If I add a `Stop` hook to a subagent's frontmatter in Claude Code, when does it fire? And does it hang around afterward?**

It fires when the subagent completes. Claude Code converts a `Stop` hook in subagent frontmatter into `SubagentStop`, which is the event it fires when a subagent finishes its work.

The hook doesn't linger. Every hook defined in a subagent's frontmatter runs only while that subagent is running, and Claude Code removes it once the subagent finishes. For a project subagent there is also a trust condition: its frontmatter hooks run only after you accept the workspace trust dialog for the folder the agent file came from, and a `-p` session doesn't count as accepting it.